Two different AWS IAM roles show up in the example response for a Managed Agents agent retrieved through the beta Get Agent (Amazon Bedrock) endpoint of the Claude API. `ExampleRole` is the creator, listed under `created_by`. The second role, `ExampleAgentRole`, is given by a `role_arn` and has the type `aws_role`:

```json
{"role_arn": "arn:aws:iam::111122223333:role/ExampleAgentRole", "type": "aws_role"}
```

The field that holds this second role is `execution_identity`.